How are theme parameters used at the component level in UI5, UI5 Web Components, or Fundamental Styles? Questions like this, along with questions about the theme parameters themselves, fall to a skill devoted to the SAP Design System and SAP Fiori design tokens. It is one of the two skills bundled in the UI Theme Designer plugin, which the Claude plugin marketplace lists for coding agents.